October 6 and October 14, 2026 matter when tracing why a Claude Managed Agents session searched differently than before. On the first date sessions began obeying the organization's **Allow web search** setting; on the second, its web search domain restrictions. After that, a result permitted by the `allowed_domains` or `blocked_domains` list on the agent's `web_search` tool was still withheld if the organization's restrictions excluded it. Both settings live on the **Capabilities** page of the Claude Console, and Anthropic announced the behavior on October 20.